**Q: Is the calibration table in the product-legal setup skill a fixed set of rules that applies to every company?**

No. The cold-start-interview skill, in the product-legal plugin of Anthropic's claude-for-legal repository, has Claude build the risk calibration table from your own past launch reviews, and it calls the table the key output. The four columns are Issue seen, How often, Typical call and Example. The skill's sample table has illustrative rows for new data collection, third-party integration, comparative marketing claims and children's data. One sample row reads:

| Issue seen | How often | Typical call | Example |
|---|---|---|---|
| Comparative marketing claim | 3/10 | Substantiation required | "'Fastest' claim blocked until benchmarks" |

Your own table reflects what actually blocked and what shipped at your company.